Tomás, a DevOps engineer at a games studio, has a prototype proxy for Claude running at `https://10.0.4.12:8443/claude`. Before asking his admin to hook it up, he wants to know whether that address will do.

It won't. A Claude Tag gateway, the service you run between Claude and your internal systems, must have a public HTTPS address with a domain name on the standard HTTPS port, for example `https://gateway.example.com`. The console turns away an address that includes a path, a port or a trailing slash, as well as an IP address, a private-network name, an Anthropic-owned host or a cloud token-exchange host. Tomás's prototype has an IP address, a port and a path.

He also has to check outbound access: the gateway must be able to reach `https://identity.anthropic.com`, where it fetches Anthropic's signing keys.